A developer at a laundromat-payments startup opens a ticket to delete two homegrown chores: a teammate reading every merge request, and a manual look through each Claude add-on before anyone installs it. He assumes that Claude can take over both.

The startup runs Claude Enterprise with customer-managed encryption keys (CMEK), which put its Claude data under its own key, and three relevant features are off in that setup:

- Code Review doesn't run on pull requests.
- Skill and plugin security scanning can't be turned on.
- Claude Security, which is in beta, is off regardless of the organization's settings.

The second item matters most for his ticket. Installation isn't blocked: skills and plugins are installed without a scan. Deleting the manual look would leave add-ons with neither check, so he closes the ticket and keeps both chores.